**Decision guide: testing an inbound IP assignment with `ip-clause-review`**

These questions follow part of the assignment gap check in the `ip-clause-review` skill, which is in the `ip-legal` plugin of Anthropic's claude-for-legal repository.

**Should the company be receiving an assignment of the counterparty's IP in work product?**
If yes, the skill tells Claude to examine the assignment language first, and it ranks this check (Step 2) as highest priority. Employment agreements, consulting agreements, statements of work (SOWs) and work-for-hire contracts all qualify, as does any other agreement with that purpose.

**How far does the assignment reach?**
The skill distinguishes three scopes: all IP created in the course of the engagement, only IP related to the company's business, and only IP created using company resources. If the scope is narrow and the work product is expected to range broadly, it is a gap.

**What does the counterparty keep?**
The pre-existing IP carveout is what the counterparty excludes from the assignment. The skill asks what is excluded and whether the list is specific or open-ended.

**Is a moral-rights jurisdiction involved?**
If the agreement is governed by such a jurisdiction, or has counterparties in one, the skill says a moral rights waiver or a non-assertion covenant matters. It names EU member states, Canada and many others as recognizing moral rights, and describes US recognition as a narrow version for visual art.

**Has the counterparty promised to sign more paperwork later?**
That promise is the further assurances clause, under which the counterparty agrees to sign whatever else is needed to perfect the assignment afterward. The skill checks whether the agreement contains one.

The resulting memo is a draft for attorney review, not a legal conclusion.